**Q: Our team runs Claude Code through Amazon Bedrock, and a colleague says AGENTS.md now works there too. Is she right?**

She is. Claude Code 2.1.281 changed AGENTS.md support so that it also works on Amazon Bedrock. The same release extended it to Google Vertex AI, Microsoft Foundry and LLM gateways. It also covered sessions that have telemetry disabled. The changelog entry for 2.1.281 reads: "Changed AGENTS.md support to also work on Amazon Bedrock, Google Vertex AI, Microsoft Foundry, LLM gateways, and sessions with telemetry disabled".